**Which observability backends can receive gateway telemetry**

A team choosing where Claude Code telemetry should land is not tied to a particular vendor when it runs the Claude apps gateway. If the backend is compatible with OpenTelemetry, it works. Encoding is not an obstacle on the relay either: OpenTelemetry Protocol (OTLP) data passes through the gateway whether it is encoded as JSON or as protobuf. To start sending data there, add the backend's URL as an entry under `telemetry.forward_to` in `gateway.yaml`.